**Authorizing daemons, pipelines and server-to-server calls in MCP**

Suppose a CI/CD pipeline needs to call Model Context Protocol (MCP) tools, or a daemon or background service needs access to an MCP server, or two servers are integrated through an API. All three are machine-to-machine cases, and the same authorization extension is recommended for each: OAuth Client Credentials. The MCP client has to support that extension explicitly, because it is never enabled by default.